**Briefing: the Canva AI session at Code w/ Claude 2026**

Code w/ Claude 2026 includes a session titled "Inside Canva AI: Architecting an agentic system for tens of millions of users." Its speaker is Danny Wu, Head of AI Products, and its listing appears on claude.com at https://claude.com/code-with-claude/session/tyo-inside-canva-ai.

*The product.* The session description presents Canva AI as a fully agentic, conversational platform that leverages Claude. It puts the platform's audience at tens of millions of users a month. That monthly figure is the scale to which the session title refers.

*The subject.* Wu walks through the architecture behind Canva AI. The description names two parts of that walkthrough:

1. The tradeoffs in cost and reliability that come with operating a platform for tens of millions of monthly users.
2. What the team would do differently if it were building Canva AI from scratch today.

*How the parts relate.* The first topic concerns Canva AI as it operates at its stated scale, where cost and reliability are the two named concerns. The second topic is hypothetical: it treats the same platform as a new build and covers the choices that the team would change.